Capabilities determine what a skill in Claude Enterprise is allowed to do when it runs: some skills run code, some search the web, and some read files. A skill runs only when the capability it needs is on. For that reason, an admin who enables a capability should check both toggles together, the capability itself and the skills that teams will rely on that need it.